**A burst of new-token calls across one organization**

Every new access token for an agent acting as itself starts with a grant that Anthropic signs, and those signatures are counted for the whole organization per minute. Should the organization exceed its allowance, the Claude Managed Agents calls affected are those that need a new token, and they fail until the following minute. This is the rate limit on signing workload authorization grants, the beta feature behind `wag` credentials.